Elena is writing one script to record the questions that connected tool servers ask her developers during Claude Code tasks. It crashes on some requests with a missing-key error when it reads the web address.

Her script runs as an `Elicitation` hook, the handler Claude Code calls when an MCP server requests user input mid-task. Beyond the common input fields such as `session_id` and `cwd`, the hook receives `mcp_server_name` and `message`. Four further fields are optional: `mode`, `url`, `elicitation_id` and `requested_schema`. The crash comes from treating `url` as guaranteed. A form-mode request, for example, can arrive with `"mode": "form"` and a `requested_schema` but no `url`. Elena can log the server name and message on every call, and check that each optional field exists before reading it. If the script then exits 0 without output, the developer still sees the usual dialog.